Checking @Claude's investigative work in Slack means running the query or following the link that comes with each finding, then comparing it with what the responder would have checked themselves. Fixes the responder confirms are left to Claude to carry out. This paired use, on real incidents and alerts, begins in incident channels; in the team's monitoring channel it happens as a reply beneath the alert bot's post or the human report that raised the issue. The claude-tag-oncall README gives this advice for its `incident-investigate` skill.